A security consultant wants to stand up an isolated environment for autonomous bug-hunting agents, and she'd rather study a working example than design one from nothing.

Anthropic's article "Using LLMs to secure source code," dated May 27, 2026, has an accompanying repo that includes skills for interactive workflows and a demo harness for autonomous scanning. The harness `README.md` is where Anthropic points readers for a reference sandbox. In that implementation:

- Agents and targets run in gVisor-isolated containers.
- Egress, meaning outbound network traffic, is locked to the model API.
- The target is built from a Dockerfile pinned to a specific commit.
- `setup_sandbox.sh` handles the setup phase.

This design reflects Anthropic's broader sandbox advice: allow only model API traffic during scanning, and pin versions so that every run uses the same code in the same environment.